Copilot Money, the personal finance app, gives a reason for offering a connector that can be added to Claude. In its Claude marketplace listing the company writes: "We believe people should be able to see their own financial data wherever they choose, and this connector makes that seamless." Both the belief and the description of the connector as seamless are Copilot Money's own statements.